**The problem that MCP's OAuth Client Credentials extension solves**

The OAuth Client Credentials extension for the Model Context Protocol (MCP) addresses a gap in the standard MCP authorization flow. That standard flow is interactive: a browser opens, the user logs in, and the user grants permission. It works well for humans, but it breaks down when no user is present. The extension gives a client a way to authenticate in that situation.